**After creating a Managed Agents session in Python, can I verify from the returned object that async tools are really on?**

Read `session.async_tools.type`, which holds `enabled`. Async tools are the Claude Managed Agents (beta) option that lets an agent answer messages while its tool calls run. With an Anthropic Python SDK `client`, plus an `agent` and an `environment` you already created, the call looks like this:

```python
session = client.beta.sessions.create(
    agent=agent.id,
    environment_id=environment.id,
    async_tools={"type": "enabled"},
)
print(session.id, session.async_tools.type)  # sesn_01... enabled
```

The output shows the session ID followed by `enabled`. This code sets no session budget. Since async tools can add runtime and token costs and a budget can't be added afterward, include one in this same request if you want to limit spending.